Rafael copied his team's coding conventions into a `CLAUDE.md` file on each build machine, and a teammate added a rules file to her pull request branch. Claude's automated commits follow neither one.

The commits come from PR Steward, which addresses review feedback and attempts to fix failing checks and merge conflicts, and the team runs it in a self-hosted environment. There, PR Steward doesn't load a `CLAUDE.md` or rules file from the runner, nor from the runner's checkout of the pull request. Switching to a managed `CLAUDE.md` wouldn't help Rafael, because PR Steward doesn't load that in a self-hosted environment either.

Instructions that PR Steward should follow belong on the repository's default branch. Rafael moves the conventions there, along with whatever his teammate wanted from her rules file.